**Q: My homemade cards say things like "Negligence duty" on the front with a long paragraph on the back. Will the claude-for-legal law-student flashcards skill write them the same way?**

No. The flashcards skill sets four card-writing rules, and that style breaks two of them.

1. One concept goes on each card, so "Elements of negligence" becomes four cards, not one.
2. The front is a question, not a topic. The skill calls "Negligence duty" bad and "What are the four elements of negligence?" good.
3. The back is a rule, not a paragraph. An answer that needs a paragraph is split into multiple cards.
4. Each card cites where it came from, so you can re-check it during drill.

The skill belongs to the law-student plugin in anthropics/claude-for-legal.